The Messages API and Claude Managed Agents are the two ways to build with Claude. Using the Messages API, a developer writes every request and any agent loop personally. Claude Managed Agents, which is now in beta, takes over running the loop and the tools, reads uploaded files, and comes with prompt caching and compaction built in.